Priya, a build engineer with low vision who uses VoiceOver, is writing a shell script that calls Claude Code and captures its answer. Out of habit she starts adding her accessibility flag to the script, and she wonders whether the `"axScreenReader": true` line in her user settings will alter what the script receives.

It won't. Screen reader mode adapts Claude Code's visual terminal interface by replacing boxes, animations and in-place redraws with plain, linear text. Scripts use non-interactive mode, started with the `-p` flag, and screen reader mode doesn't change it. Non-interactive mode already writes plain text.

```bash
claude -p
```

Priya can leave `--ax-screen-reader` out of the script and keep her user setting as it is for interactive work. Non-interactive mode remains an alternative for scripting.